# Troubleshooting: group membership rebuilt from the Claude Compliance API looks wrong

**Symptom.** A script replays group membership events from the Claude Compliance API's activity feed (`GET /v1/compliance/activities`), and its result differs from the group's actual members.

**Cause 1: failed requests are treated as if nothing happened.** The activity `group_member_addition_failed` means that a request to add members failed, but some of the requested members may have been added before the failure. The same holds for `group_member_removal_failed`: part of the removal may already have gone through. On both types, `member_ids` lists the members that the request attempted to change, so it does not show which changes took effect. Mark those members as uncertain.

**Cause 2: every ID is assumed to be a user.** On `group_member_added`, which records that one or more members joined the group in `group_id`, the `member_ids` array can contain service account IDs (`svac_...`) as well as tagged user IDs. The same mix appears on `group_member_removed` when a service account was removed.

**Cause 3: a listed ID is read as proof of earlier membership.** If a removal request named someone who was not in the group, `group_member_removed` still lists that member, as a user ID.

**Cause 4: a failed removal is searched for service account IDs.** On `group_member_removal_failed`, `member_ids` always holds user IDs. Whether a member was a service account is established only once its removal succeeds, so an ID in this event does not show what kind of member the request targeted.

**Also check.** The `member_ids` field is optional on all four types, so the script must handle its absence.